**What counts as a "source document" in a trial, and what standards does it have to meet? I'm going by the clinical-trial-protocol skill.**

The skill in anthropics/life-sciences defines source documents as original records of clinical findings, observations or activities. Its examples include medical records, progress notes, lab reports, imaging reports, ECG printouts, device interrogation reports and study-specific worksheets. Such a record must be contemporaneous, meaning recorded at the time of the event, and original, meaning the first recording of the information. It must also be accurate and complete, legible, and attributable, which means signed and dated by the person performing or recording the procedure. Finally, it must be traceable to the participant, with the subject ID included.